The array form of server-side refusal fallback names explicitly which models may take over a refused request. It uses the same beta as the `"default"` form, `server-side-fallback-2026-07-01`, and is documented only for the Claude API and Claude Models on Google Cloud (Anthropic managed). In the Anthropic C# SDK, the list on the beta messages call must be wrapped in `new(...)`, since a bare `[...]` doesn't compile on the request.

```csharp
Fallbacks = new([new("claude-opus-4-8")]),
Betas = ["server-side-fallback-2026-07-01"],
```